**`stop_reason` values**

`stop_reason` is the field of a beta Claude Messages API response that gives the reason the response stopped. It takes one of ten values: `end_turn`, `max_tokens`, `stop_sequence`, `tool_use`, `pause_turn`, `server_timeout`, `compaction`, `refusal`, `model_context_window_exceeded` or `schema_enforcement_failed`. The field can also be null, but in just one place: the `message_start` event of a streaming response.